**What the workshop's on-call agent can look up**

To investigate an incident, an on-call assistant needs to know how healthy a service is, what it depends on and what was recently deployed. It also needs alerts, metrics, runbooks and write-ups of earlier incidents. In Anthropic's `agent-sdk-workshop`, the SRE / Incident Response Agent breakout supplies all of this as mock data in five categories: service status, alerts, metrics, runbooks and past post-mortems.